# Review comments: runbook for cleaning up after Claude Desktop SSH sessions

The draft runbook covers a macOS machine on which Claude Desktop's SSH sessions ran Claude Code for a user signed in with a Claude account.

```text
A. Nothing is left running once this prints no output:
   pgrep -fl "$HOME/.claude/remote/"
B. Sign-ins end at our organization's session length.
C. Plugin files on the remote machine hold no secrets.
D. MCP settings stay on the user's computer.
```

**Line A: incomplete.** That `pgrep` command finds Claude Code and Desktop's `server` helper, but not programs that Claude Code left in the background. Add `ps -u "$(id -un)" -f`, and end whatever you recognize there as launched by Claude Code.

**Line B: true for only one sign-in.** The sign-in that Desktop can create for a remote machine lasts up to 30 days or the organization's session length, whichever is shorter. An SSH session can instead run on the sign-in of Desktop's Code tab, which is separate and lasts up to 30 days no matter what session length we set.

**Line C: not guaranteed.** `~/.claude/remote/plugins/` receives unredacted copies of most of the user's enabled user-scope plugins and most of the plugins and skills enabled on their Claude account. A secret in any of those files, a plugin's `.mcp.json` included, is copied with them.

**Line D: wrong.** From `claude_desktop_config.json`, Desktop passes each MCP server's arguments to the remote machine unchanged, plus that server's environment variables starting with `MCP_`. Replace the line with guidance to keep secrets out of both unless the remote machine is trusted with them.